Which of the keys behind a ski resort's lift-status chatbot will stop working mid-season, and which will run indefinitely? The developer on call has been asking colleagues in chat and getting shrugs.

The Claude Platform Admin API puts the answer on each API key that it returns. Three fields are always included. `expires_at` says when the key expires, and it is `null` for a key that has no expiration. `principal` gives the identity that the key acts as, and `scope` gives where the key can work.

A short Python SDK script picks out the keys that never expire and shows whose they are:

```python
import anthropic

client = anthropic.Anthropic()

for api_key in client.organization.api_keys.list(limit=10):
    if api_key.expires_at is None:
        print(api_key.name, api_key.principal, api_key.scope)
```

With no `workspace_id` filter, the loop covers every Developer API key that the calling credential can list.